**Q: Prompt improver in the Anthropic Console: what does it actually do to a prompt?**

As Anthropic described it on October 14, 2024, the prompt improver strengthens an existing prompt by five methods:

1. **Chain-of-thought reasoning** adds a section where Claude thinks through the problem before responding.
2. **Example standardization** puts examples into a consistent XML format.
3. **Example enrichment** adds chain-of-thought reasoning to existing examples.
4. **Rewriting** clarifies the structure and fixes minor grammar or spelling issues.
5. **Prefill addition** prefills the Assistant message to direct Claude's actions and enforce output formats.

Two of the five, standardization and enrichment, work on the examples that the prompt already contains.